A sales-email composer built on Claude Managed Agents has a stop button that sends `user.interrupt`. After someone presses it, the half-written draft keeps its blinking cursor forever, because the interface is waiting for the finished message.

The draft on screen is a live preview, text assembled from `event_delta` events while the model generates. Normally the buffered `agent.message` arrives and replaces it. If the turn errors or is interrupted, that buffered event may never arrive, so it cannot be the only trigger for ending a preview.

`span.model_request_end` still arrives in those cases. The composer should treat it as the cleanup point: on seeing it, close any preview that has not been reconciled with a buffered `agent.message`. On a normal turn the message precedes `span.model_request_end`, so nothing is left open by then. The partial text of a closed preview is not to be treated as final.